Stating in natural language what an Agent Skill should accomplish might one day suffice, leaving the model to work out the method. Anthropic raised this possibility in March 2026, saying better models may blur the boundary between "skill" and "specification." At that point a SKILL.md file still served essentially as an implementation plan covering the how. Evals, by contrast, already captured the "what," and Anthropic said such a description may eventually become the skill. The step toward that future, in Anthropic's view, was the eval framework released in skill-creator.